**In a C++/CLI ref class, the method with the tilde is the one the garbage collector runs, right?**

It is the other one. In a C++/CLI `ref class`, the tilde method `~ClassName()` is the destructor, and it runs when C# calls `Dispose()` or leaves a `using` statement. The exclamation-mark method `!ClassName()` is the finalizer, and the garbage collector calls it if Dispose wasn't called. For a class named `ManagedWrapper`, those are `~ManagedWrapper()` and `!ManagedWrapper()`.

The UI Integration Guide for Zoom Video SDK Windows, from the Zoom plugin in anthropics/knowledge-work-plugins, defines both on the same wrapper in its Pattern 4, whose stated goal is to guarantee native resource cleanup. The destructor covers callers that dispose of the object, and the finalizer covers callers that don't.